**Q: Am I right that a tiered exit ticket is enough to satisfy the formative check in a differentiated ELA lesson?**

Yes. Rule R5 in the ELA reference of Anthropic's `k12-lesson-differentiation` skill says a tiered exit ticket counts as the formative check, one of four elements it requires in every differentiated lesson.

The rule defines the check as a concrete prompt that gauges student readiness, placed either mid-lesson or at the end of the lesson. A vague instruction does not qualify, and the rule names "monitor students" as an example of what fails. The check also has to appear in two places: the teacher plan and the per-level student materials, meaning the handouts for the below-, at- and above-level tiers.